**Design note: lowering effort for a web-research agent on Claude Fable 5**

*Context.* Our agent gathers information from the web and fills in large tables, running on Claude Fable 5 at the default effort through Claude Platform. Effort is the request setting that exchanges cost for intelligence. We want lower spend.

*Closest evidence.* WideSearch, introduced by Wong et al. in 2025, resembles our workload: its tasks are broad web research, and grading checks a many-row table for completeness and accuracy. Anthropic evaluated 200 problems, repeating every configuration 3 times.

*What the measurements show.* Anthropic reports Claude Fable 5 results across WideSearch, DeepWideSearch, BrowseComp and GDPval. Paying for the default effort brought no measurable gain over `medium` on any of them, and `medium` cost roughly 70% to 87% of the default at equal accuracy. Dropping to `low` removed between a third and a half of the per-task cost, at a price of 1 to 3 points.

*Limits on the evidence.* Unless a reference says differently, the numbers in Anthropic's cost and intelligence guide are from its internal runs, and costs are USD at the list prices of the day each benchmark ran unless otherwise noted. Many of the guide's benchmarks are also public. Models might have seen the tasks while training, which can inflate scores and alter costs unevenly across models and settings.

*Proposal.* We will run our own research tasks on Claude Fable 5 at the default, `medium` and `low`. We adopt `medium` if accuracy holds, and consider `low` for jobs where a loss of a few points is tolerable.